With Gusto connected, the payroll-prep skill in Anthropic's small-business plugin stages an owner-approved run through three tool calls. First, `list_payrolls` finds the unprocessed payroll, using an `end_date` a few weeks ahead and this filter:

```
processing_statuses: unprocessed
```

The forward date matters because the date filter is on the pay period, and a bare call can miss a period that has not ended yet. Claude takes the payroll with the nearest check date, reads it with `get_payroll`, then writes the approved hours, PTO and any bonus lines with `update_payroll`.